**No policy warnings in any SSH session and nothing in our collector. Does silence mean the hosts are fine?**

Silence from Claude Desktop's SSH policy check (version 3.6556.1 or later) doesn't show that a host applies your policy. You get neither the "Your organization's policy isn't fully applied" message nor the `desktop_ssh_policy_check_failed` event when the host's Claude Code version doesn't report its permission rules. Both are also missing when your policy contains no deny or ask rule, unless Claude Code itself reports that it left the policy out. Restarts matter too: once Claude Desktop restarts, a session won't display the warning again until Claude Code has answered again.